Reading a dynamic workflow, the plan an agent writes for a workflow run in Claude Managed Agents (beta), is worthwhile in three situations beyond tuning a past run. The first is after the first run that follows a change to the agent's system prompt. The second is when a phase is open and no thread is created during it. The third is when results differ from one run to another. Each reading takes a paid turn, since the agent has to print the text.